**Q: Which flags do I pick from when building a patent chart with the claude-for-legal `/claim-chart` skill, and what is each for?**

Patent mode has three sub-modes. `--infringement` maps claim elements against an accused product and is meant for PLR (Patent Local Rule) 3-1 infringement contentions, response exhibits in IPR/PGR (inter partes or post-grant review) proceedings, and complaint exhibits. `--invalidity` maps claim elements against prior art, for PLR 3-3 invalidity contentions, IPR/PGR petition exhibits, and §102/§103 defenses. `--review` audits a chart that someone else produced. These flags belong to the litigation-legal plugin's skill and accompany `--patent`, which selects patent mode.